# How to Resolve a Math Standard with `find_standard_statement`

These are the steps that the `k12-check-for-understanding` skill, from Anthropic's anthropics/k12-teacher-skills repository, gives Claude for turning a teacher's topic into a specific standard. They apply when the Learning Commons Knowledge Graph connector is available. The skill's product is a math check of 1–3 items, so the standard has to be both correct and narrow.

**1. Infer the code and look it up.** Work out the likely standard code from the topic, then call:

```
find_standard_statement(code="<code>", academicSubject="Mathematics")
```

**2. Honor a named state framework.** If the teacher names one, such as TEKS, SOL, OAS, CA or MA, add the state to the call and use that framework's own codes. A CCSS code should not stand in as a proxy.

```
find_standard_statement(code="<code>", academicSubject="Mathematics", jurisdiction="<state>")
```

**3. Retry when the lookup is empty.** Try again with `keywords=[...]`, filling the list with the distinctive content words of the topic.

**4. Check for `subStandards`.** When the result lists sub-parts, one of them is usually the right anchor. A parent standard that spans several sub-parts covers too much ground for 1–3 items.

**5. Store three values.** Save the statement word for word, since it appears in the meta block and is never paraphrased. Save the code as well. Save the `caseIdentifierUUID` too, because the later Knowledge Graph calls for learning components, progression and misconceptions all take it.

**6. Confirm the match.** Compare the resolved standard with the teacher's request and confirm that it is the one they asked for.